An MCP tool hook is a Claude Code hook handler with `"type": "mcp_tool"`. When its event fires, it calls a tool on a configured MCP server. On top of the common hook fields, two fields are required: `server` names the configured server and `tool` names the tool to call there. Two more are optional: `input` carries arguments for the tool, and `onFailure` takes `"continue"` or `"block"`.

```json
{
  "type": "mcp_tool",
  "server": "my_server",
  "tool": "security_scan"
}
```